Speed was the deciding factor when a home warranty provider picked the model for its Claude support chatbot. Replies were shown only once complete, so every extra second meant a homeowner staring at an empty bubble. The developer ruled out a more advanced model for explaining coverage terms because its base latency was higher.

Streaming gives a reason to revisit that choice. When text is displayed progressively, the impact of longer processing times is mitigated, and in some cases this makes it possible to use more advanced models with higher base latencies. The homeowner begins reading about water heater coverage before generation has finished.

The condition matters: this holds in some cases, not all, and what streaming reduces is perceived response time. To try it, the provider uses the Anthropic Streaming API, has the front end display each text chunk as it arrives, and saves the full response.